The beta header value `experimental-claude-tag-2026-10-21` belongs to an API that is restricted to Claude Enterprise organizations, so an organization outside Claude Enterprise cannot use it. That API is the Claude Tag API, currently in beta status. A developer who plans to manage Claude Tag Bundle credentials from code, meaning the secrets behind Claude's calls from Slack to outside services, should first confirm that the organization is on Claude Enterprise.